# Questions about outbound connections in Claude Code cloud sessions

**What sits between a session and the internet?**
When a Claude Code cloud session runs in an Anthropic-hosted environment, internet traffic leaving its VM crosses an HTTP/HTTPS security proxy. The proxy's roles are blocking malicious requests, rate limiting and abuse prevention.

**Is that true of self-hosted environments?**
No. A self-hosted session's outbound traffic exits through your own network boundary. The remaining answers concern Anthropic-hosted sessions.

**Why does `curl` print `CONNECT tunnel failed, response 403`?**
Look at the environment's network access, the setting that allows or denies connections from a session, and confirm that it permits the host.

**Chrome shows `net::ERR_TUNNEL_CONNECTION_FAILED`. Is the check different?**
It is the same one: see whether network access allows the host that Chrome tried to reach.

**What about `handshake failure`?**
This message points to the other end of the connection. When `curl` or another preinstalled tool reports it, the server may support only outdated encryption. The person who runs that server is the one to check and update it.

**Can a session download a committed file from a public GitHub repository?**
Yes, under one condition. Such files are served from `raw.githubusercontent.com`, a domain that the security proxy handles in place of the dedicated GitHub proxy. The domain is part of the default allowlist, so the download works for as long as the environment's network access allows that list. The **Default** environment uses **Limited** access, which reaches package registries and other allowlisted domains.